**Q: Looking at a row from the skill usage API, how do I work out which skill it describes? Some names look like random IDs.**

Four fields identify the skill in each `data` row of the Claude API's Get Skill Usage endpoint (`GET /v1/organizations/analytics/skills`, Claude Enterprise plan, `read:analytics` scope):

- `skill_name` is the skill's name, which can be an opaque skill id.
- `skill_display_name` gives a readable name for such ids. It can be null, for example for Anthropic-provided plugin skills and generally for members' own skills.
- `plugin_id` is the ID of the plugin the skill came from. It is null when unknown and for Anthropic's plugins.
- `share_status` (claude.ai only) is `organization`, `private` or `public`. It is null for skills used only in Claude Code or Office, or when share-status reporting isn't yet available for the organization.